**I usually leave my tools on "always allow." With the CoCounsel Legal connector, it sounds like it's my job to make sure that setting doesn't leak content to other AI tools. True?**

True. The Usage Terms on the Claude marketplace page for the Thomson Reuters CoCounsel Legal connector make you responsible for configuring your connected environment so that Thomson Reuters content is not routed or exposed to a prohibited tool. One prohibited destination is another "Professional AI Tool," a third-party application or service whose primary purpose is AI-driven legal, audit, tax, compliance, or accounting research, analysis, drafting, summarization, automation, or similar tasks. The terms address approval settings directly: your responsibility includes not relying on any "always allow" or "auto-approve" setting that would permit that routing or exposure.